**I can't find a size limit setting anywhere on my Claude OpenTelemetry destination. Someone told me it exists. Where is it?**

Check **Span content** first. That setting, in the **Traces** section of the Claude Console form, has two values: **Metadata only** and **Full content**. The size field belongs to **Full content**, where it sits under **Advanced** as **Maximum content size in MB**.

The field is optional and sets the most content that the Claude API sends in each span. The Console fills in a value based on the **Provider** (observability platform) that you selected, and you can change it to fit what that platform accepts. An empty field doesn't mean zero: the API then sends as much content as it allows.